A music teacher trying the Sheet Music example server in Claude Desktop asks Claude for a short melody. Before any notation shows up, a prompt asks whether Claude may display something, and he isn't sure which button to press.

That prompt is Claude asking for permission to display an MCP App, the interactive UI that an MCP server renders inside a Claude conversation. Two choices let it through. **Allow once** is the one to click for this display. **Always allow** is meant for a server that he trusts. After he grants permission, the app renders inline in the conversation. Since he is only trying out the example, **Allow once** suits him now, and **Always allow** fits once he has decided that he trusts the server.